The setup component and the tunnel client are the two parts of a Claude Enterprise MCP tunnel stack that can connect to Anthropic through your network's HTTP forward proxy. The arrangement works with a forward proxy that intercepts TLS and with one that leaves TLS alone. The forward proxy belongs to your network. It is separate from `mcp-proxy`, which is the tunnel stack's own proxy.